# Experiment plan: comparing models fairly on inherited conversations

A team has a pool of long conversations begun on Claude Opus 5 through the Claude API, stored with their signed `thinking` blocks. It wants to continue each one on Claude Opus 5.5, Claude Sonnet 5.5 and Claude Fable 5.1 and compare the answers. Which model can read which blocks affects the design.

**Unequal starting context.** Claude Opus 5.5 and Claude Fable 5.1 both read Claude Opus 5's thinking. Claude Sonnet 5.5 does not, so that arm works without the earlier reasoning.

**Crossover order.** If conversations later swap arms, direction matters. Claude Fable 5.1 reads Claude Opus 5.5's blocks, one of six other models that do; the rest are Claude Mythos 5.1, Claude Fable 5.2, Claude Mythos 5.2, Claude Opus 5.6 and Claude Sonnet 5.6. Claude Sonnet 5.5 is absent from that list. Neither Claude Opus 5.5 nor Claude Sonnet 5.5 reads any Claude Fable or Claude Mythos block. Claude Opus 5.5 does accept thinking from Claude Sonnet 5.5, Claude Haiku 5.5 and earlier Opus, Sonnet and Haiku models.

**Cleaning the pool.** For the Claude Fable 5.1 arm, fixing typos in old turns before the run is safe with respect to the prefix check, which tests whether the history ahead of a block changed. Claude Opus 5's blocks carry no conversation record for Claude Fable 5.1 to compare. Once Claude Fable 5.1 has produced turns, those can fail, so finish the edits first.

**Baseline turns.** Inserting a Claude Opus 5 turn into the Claude Fable 5.1 arm costs the arm nothing afterward if the client preserves the history. In a four-turn observation, Claude Fable 5.1 read its earlier blocks, the older model's block and its newer blocks. The older model, given that history, keeps its own thinking and drops only Claude Fable 5.1's.